# The review of shell commands in Manual mode

When Claude Desktop on 3P uses Claude Models on Google Cloud (Anthropic managed) as its inference provider, version 19.39161.1 or later adds a check to sessions in the Claude tab that run in **Manual** mode. The session asks the inference provider to review Claude's shell commands and the sub-agents that Claude starts. The runs of a scheduled task are included, and so is a chat where advanced file analysis is on. The review happens even where `autoModeEnabled` is `false`, and Claude Desktop has no setting that turns it off.

Each request of such a session describes the session to the provider, with details such as folder paths and a user name. Anthropic operates this provider, and users' conversations are sent to Anthropic.

What happens to a command depends on the result:

- **The review flags the command.** It doesn't run, and Claude doesn't ask the user.
- **The command gets no verdict.** The organization's `builtinToolPolicy` setting decides. By default the command runs, although Claude can refuse it if the request's content prevented the review, for example because the request was too long. If the policy sets `Bash` to `"ask"`, Claude asks the user before running it.

The request for a review is part of what Claude Desktop sends, so an organization's own proxy can interfere with it. If the proxy refuses requests that ask for the review, turns in the Claude tab can fail. The proxy should pass each request through unchanged.